When stadium tour tickets go on sale, a ticketing site's inbox floods within minutes. The developer needs each message labeled (refund, seat change, lost ticket), sent to the right queue and mined for an order number, all while fans wait on the page. A larger agent also needs helpers for small lookups.

Claude Haiku 5.5 is built for high-volume, latency-sensitive work, meaning many requests where delay matters. Its example uses line up with the ticketing jobs:

- **Classification:** labeling each message.
- **Routing:** picking the queue.
- **Extraction:** pulling out the order number.
- **Subagent tasks:** handling lookups delegated by another agent.

Adaptive thinking is on by default in Claude Haiku 5.5, and the developer can optionally set `effort` to trade response quality against speed and cost.